Getting an earnings-review agent running as a Claude Managed Agent takes an Anthropic API key and two MCP URLs, one for FactSet and one for Daloopa. They go into `ANTHROPIC_API_KEY`, `FACTSET_MCP_URL` and `DALOOPA_MCP_URL`. With those exported, one command issued from the template's own directory in `anthropics/financial-services` deploys Earnings Reviewer, with the relative path climbing two levels to the `scripts` folder:

```bash
export ANTHROPIC_API_KEY=sk-ant-...
export FACTSET_MCP_URL=... DALOOPA_MCP_URL=...
../../scripts/deploy-managed-agent.sh earnings-reviewer
```